What the daily re-read adds to a Security posture integration with the Compliance API Activity Feed is coverage for two gaps. It runs the ordinary read loop once a day, with a look-back window of 15 days where the frequent runs use 4 hours. The first gap is an activity that becomes queryable late, up to 14 days after its `created_at`. The second is the set of activities missed because the frequent runs failed or stopped for longer than 4 hours.